**`"between_tools"`: progress updates without reasoning**

`"between_tools"` is one of the thinking types for Claude API tool loops, the exchanges in which Claude calls tools and receives results. It yields no reasoning ahead of the first tool call and none after a tool result. What it does return after a result is progress updates that come back with text. The type `"disabled"` goes further and gives no thinking at either point in the loop.